Claude Haiku 5.5 and Claude Sonnet 5.5 need a different way of relaying input that the user types mid-task in a Claude Messages API agentic loop. Both are trained to resist prompt injection through tool results, so they might regard a system message right after a tool result as untrusted text and ignore it. On these models, add the user's words as a `text` block after the last `tool_result` in the same `user` message:

```json
{
  "role": "user",
  "content": [
    { "type": "tool_result", "tool_use_id": "toolu_01", "content": "12 passed, 0 failed" },
    { "type": "text", "text": "Also update the changelog before you finish." }
  ]
}
```